Weather-risk estimates in a crop-insurance tool are occasionally revised a few minutes after they finish. The developer told Claude the estimate was in progress, later delivered the finished figure, and then tried to push the revised figure as one more answer to the same request.

Async tools in the Claude Messages API close a call at its final result. A result that arrives after a running result (`status: "running"`) and then a final one triggers the 400 error `was sent after the call ended`. The extra `tool_result` has to be dropped from `messages`.

Dropping it means that Claude never receives the revision. If Claude still needs the new figure, the application should return it from a later tool call. One example is a call to a tool that reports the work's status, which here could include the current estimate.